**The guard clause `break unless ... :requires_action` (Anthropic Ruby SDK)**

This one-line guard sits in the idle branch of an event loop for Claude Managed Agents (beta), Anthropic's agent sessions reached through `client.beta.sessions`:

```ruby
in :"session.status_idle"
  break unless event.stop_reason.type == :requires_action
```

It reads the reason that the session gave for going idle. A value of `:requires_action` means that the session is waiting on your client, so the guard does nothing and `stream.each` moves on to the next event. Every other stop reason makes the guard fire, and the loop ends. The check exists because a `session.status_idle` event alone does not prove that the work is finished.